A museum kiosk running .NET streams Claude's exhibit explanations to visitors and must never show a crash screen. Its developer needs to know which exceptions the Claude C# SDK's base class misses.

`AnthropicApiException` catches every error response, `AnthropicSseException` an error event in a stream, and `AnthropicServiceException` both. `AnthropicIOException` is a connection failure before a response arrives. `AnthropicException` covers all of these, but two failures use .NET's own types: a client timeout (the SDK stopped waiting) is `TaskCanceledException` in `System.Threading.Tasks`, and a connection that drops in mid-stream is `IOException` in `System.IO`.

```csharp
try { await StreamExplanation(); } // calls Claude
catch (AnthropicServiceException) { Show("Claude returned an error."); }
catch (AnthropicIOException) { Show("Could not connect."); }
catch (AnthropicException) { Show("Request failed."); }
catch (TaskCanceledException) { Show("Timed out."); }
catch (IOException) { Show("Connection dropped."); }
```